**Which `gh` a self-hosted session gets**

A session on a Claude Code self-hosted runner (a public beta for Team and Enterprise plans) never has two GitHub command-line tools named `gh`. If Claude Code finds a `gh` on the `PATH` it starts with, that installed copy is the one the session uses, and nothing else is supplied. An operator running Anthropic-managed git who prefers that Anthropic supply the GitHub credential should build the runner image without the GitHub CLI. Claude Code v2.1.287 or later can then provide its built-in `gh`, which offers the single command `gh api`, in sessions where Anthropic serves it.